**I just installed the LegalZoom plugin for Claude, so I assume I can talk to one of their lawyers right away without signing up for anything else?**

Installing the plugin is not enough for that. The feature that reaches a lawyer is the attorney-assist skill, and it requires a LegalZoom Business Attorney Plan. The skill verifies your plan entitlements as part of its process. With the plan in place, attorney-assist connects you directly to a LegalZoom attorney, and the connection carries full conversation context. After the plugin's `/review-contract` command has flagged issues in a contract, this skill is the way to schedule a consultation about them.